**Knowing when proxy detection has finished**

An app using the Zoom Meeting SDK on Windows learns that it may safely authenticate from a callback that reports the end of proxy detection. Two more callbacks deliver proxy settings and SSL certificate verification notices. In the pattern given by the Zoom plugin (partner-built, in Anthropic's knowledge-work-plugins repository), the three overrides are these:

```cpp
void onProxyDetectComplete() override
void onProxySettingNotification(IProxySettingHandler* handler) override
void onSSLCertVerifyNotification(ISSLCertVerificationHandler* handler) override
```

The first one is the signal to go ahead. All three belong to a class derived from `INetworkConnectionHandler`, for which the app includes the header `network_connection_handler_interface.h`.